# How to Listen for Participants, Video, Devices and Commands in the Zoom Video SDK for Web

In the Zoom Video SDK for Web, `ZoomVideo.createClient()` returns the singleton `VideoClient`, and `on(event, callback)` subscribes to events.

```typescript
const client = ZoomVideo.createClient();

client.on('user-added', (participants) => { /* array */ });
client.on('peer-video-state-change', ({ action, userId }) => { /* 'Start' or 'Stop' */ });
client.on('device-change', () => { /* no payload */ });
```

**Step 1: Track the session.** `connection-change` delivers a `ConnectionChangePayload` when the connection state changes. `user-added`, `user-removed` and `user-updated` fire when a participant joins, leaves or is updated. All three deliver an array, `ParticipantPropertiesPayload[]`, so write those handlers to iterate.

**Step 2: Track video.** A peer turning video on or off raises `peer-video-state-change` with `{action: 'Start'|'Stop', userId}`. The remaining video events are `video-active-change` with `{state: VideoActiveState, userId}`, `video-capturing-change` with `{state: VideoCapturingState}`, and `video-dimension-change` with `{width, height, type}`.

**Step 3: Track devices and network.** `device-change` means a device was added or removed, and it carries nothing. A permission change raises `device-permission-change` with `{name, state}`. Network quality is reported by `network-quality-change` with `{level, type, userId}`.

**Step 4: Receive commands.** The `CommandChannel` feature client sends text to everyone with `send(text)` or to one user with `sendToUser(userId, text)`. A received command raises `command-channel-message`, whose payload is `{senderId, senderName, text, timestamp}`. The channel's status arrives through `command-channel-status` as a `ConnectionState`.

To unsubscribe, call `off(event, callback)`.